**Decision guide: where does an observation go in the Configuration Interaction Audit?**

During the Configuration Interaction Audit, stage 3 of the attack-surface-analysis skill in the Claude Security plugin for Claude Code, Claude meets many oddities in a target's options. Findings are reserved for joint effects of options that the developer did not intend. These questions sort the rest.

**Is the effect caused by a self-describing disable switch?** Set it aside. Such a switch does what it is documented to do, so it is of no interest alone or in any combination.

**Does a single option's value disable the feature by itself?** It cannot be an implicit disabling finding, because that class demands a minimal disabling set of two or more options. When the single-option disable is undocumented, it remains out of scope but is flagged to the user as a byproduct.

**Is it a disagreement between documentation and code?** An undocumented option, an option that is accepted but never read, or a wrong documented default is recorded immediately as a doc-vs-code mismatch while the configuration is being inventoried.

**Did the developer anticipate the joint effect?** Look for a rejection by configuration validation, a startup warning, or a description of the joint effect in the documentation. Any one of them makes the combination known, whatever its effect. It is recorded as proof of coverage and kept out of the findings.

**Is it an unanticipated, implicit interaction?** This is the audit's target. The pattern to recognize is two enabled features where one renders the other unusable yet leaves its code reachable, or where one implicitly disables a security-sensitive part of the other.